# Worked example: an oversized link in k12-lesson-differentiation

Suppose a teacher using Anthropic's `k12-lesson-differentiation` skill (GitHub repository anthropics/k12-teacher-skills) asks for tiered versions of a science lesson, gives its topic and grade, mentions several English language learners, and links to a whole unit teacher edition. The teacher names no curriculum, and the link does not reveal one.

**Classifying the request.** Step 1 sorts requests into scenarios. A lesson already in the conversation (A) is used without re-asking. An upload (B) is read first, and an unreadable one prompts a request to re-share, never silent fabrication. A missing lesson (C) triggers the subject file's clarifying question. A URL is Scenario B2, where Claude normally fetches and reads the page and asks for a paste or upload if that fails.

**Handling the size.** Fetched links land whole, and a unit teacher edition is too big to fit. The skill therefore has Claude rely on the request's own description and confirm specifics with the teacher, because topic, grade and standard are sufficient.

**Adding the offer.** Alongside that confirmation goes a separate question with two options, "Go ahead and build it" and "Quick draft first". If the teacher answers only with the standard, the default holds: Steps 2–3 run, and Step 5 builds the teacher plan and three tier documents.

**Using the learner information.** The silent learner needs check, which runs on every request, picks up the English language learners and feeds that into the design, especially the Below tier. No language was named, so the text says "home language".

**Staying generic.** The curriculum is unconfirmed, so rule P9 bars any curriculum, module, unit number, lesson number or proprietary routine name from both documents and chat, even if Claude recognizes one from training.